**The `immutable` cache header on full tiles and full entry bundles**

`Cache-Control: private, max-age=604800, immutable` is sent with exactly two kinds of response from the Access Transparency transparency log (beta, Compliance API): full tiles, which hold Merkle tree hashes, and full entry bundles, which hold the leaf bytes of logged events. Their content never changes. Partial tiles do not get this header. They are served with `Cache-Control: private, no-store`, as are checkpoints, proofs, keys, errors and every other response of the log.